Suppose an agent in the Claude Managed Agents beta should have Anthropic's `xlsx` skill along with version 1 of a skill that the team built. The Anthropic skill is written as `{"type": "anthropic", "skill_id": "xlsx"}`. The team's skill is written as `{"type": "custom", "skill_id": "skill_abc123", "version": "1"}`, with the version given as a string. Both objects are attached by listing them in the `skills` array when the agent is created.